**Is "How finance teams use Claude Cowork" just slides, or is there a demo?**

There is a demo. Anthropic's on-demand webinar "How finance teams use Claude Cowork" includes a hands-on demonstration in which Claude Cowork works through what Anthropic calls "real finance artifacts." Four of them are named: rolling forecast updates, variance commentary, flux analysis and board-packet assembly. The demo sits alongside other topics in the same webinar, including where Cowork fits in a finance workflow and how Anthropic's own finance team uses it.